# Upgrade notes: what 0.121.0 and 0.136.0 change for TypeScript tool runner code

Two versions of `@anthropic-ai/sdk` matter to anyone streaming from `client.beta.messages.toolRunner` with `stream: true`. The tool runner is the SDK helper that calls Claude, executes requested tools and continues the conversation.

## 0.136.0: where the eager flag goes

Eager input streaming delivers a tool's input as it is generated. From 0.136.0, `betaZodTool` accepts the flag beside its other options. Before that version, the flag is spread onto the returned tool.

```typescript
import { betaZodTool } from "@anthropic-ai/sdk/helpers/beta/zod";
import { z } from "zod";

const options = {
  name: "get_weather",
  description: "Get current weather for a location",
  inputSchema: z.object({
    location: z.string().describe("City and state, e.g., San Francisco, CA"),
  }),
  run: async ({ location }: { location: string }) => `72°F and sunny in ${location}`,
};

// 0.136.0 and later
const current = betaZodTool({ ...options, eager_input_streaming: true });

// before 0.136.0
const older = { ...betaZodTool(options), eager_input_streaming: true };
```

## 0.121.0: stop reasons

Starting with 0.121.0, the runner resumes a turn that ends in `pause_turn` by itself. Application code therefore lets `pause_turn` through and does not report it as a cut-off tool input.

Releases older than 0.121.0 carry a hazard: when a turn ends with `max_tokens` and a `tool_use` block, with `refusal`, or with `schema_enforcement_failed`, they run that turn's tools anyway. Each iteration of the outer loop should call `await messageStream.finalMessage()` and inspect `stop_reason` for those three cases.

Zod validation does not replace that inspection, since an input that was cut short can still satisfy the schema. When a turn contains a `tool_use` block and its `stop_reason` is neither `tool_use` nor `pause_turn`, stop before the tool executes. Throwing a custom error such as `TruncatedToolInput`, and excluding it from any retry logic, does this.